About 200 API calls is the cost of a 10-row campaign with 4 candidates per row: 40 designs, at roughly 5 calls each for autofill, export and polling. Set against a Canva cap of 100 requests per minute per token, that load is a problem, and running requests in parallel aggravates it. These figures are given in `reference/gotchas.md` for the social-content-engine skill, which belongs to Anthropic's small-business plugin.